When a small business tool has no native Claude connector and no suitable Zapier connection, and the search for a documented API is finished, one more check remains before concluding that nothing exists: can the tool export its data on a schedule? Although it comes fourth in the search order, that option is rated as underrated and often the best answer. The ordering and the rating both come from `discovery.md`, a guide in the build-connector skill of Anthropic's small-business plugin (GitHub repository anthropics/knowledge-work-plugins).